Charm Industrial sells carbon removal credits to companies seeking to offset their emissions. Each credit is a verified certificate representing one ton of CO₂ permanently removed from the atmosphere. Anthropic's case study on the company names Stripe, JP Morgan and Google as customers that rely on these credits.